An e-sports league's operations page has two tabs of cloud-run sessions. The tab sorted by last change gets throttled sooner than the other, though both use the same key for Anthropic's Compliance API.

The difference is one query parameter on the remote session list, `order_by=updated_at`. A request with it that the shared limit (600 requests per minute per parent organization) lets through also counts against a lower limit for that order. On such a response, the `anthropic-ratelimit-requests-*` headers describe whichever of these two limits refused the request, or else the one with fewer requests left.

The developer can pace that tab from `anthropic-ratelimit-requests-remaining` on its own responses, without assuming the number refers to the shared budget. After a 429, the tab waits the seconds in `retry-after` and keeps its pagination cursor where it was.